`agent_with_overrides` is a form of the `agent` parameter of a Claude Managed Agents session. It lets the session override the agent's `model`, `system` or `tools`, and the change applies to that session only. Those three settings are normally set on the agent object, which must still exist before the session is created (in Python, through `client.beta.agents.create()`).